**Claude pulled a bunch of my emails into a conversation. Where does that data end up, and how do I get rid of it?**

Data that Claude retrieves through the Google Workspace connectors (Gmail, Google Calendar, and Google Drive) is stored on Anthropic servers, protected by Anthropic's security infrastructure. It is retained together with the chat in which it was retrieved.

Because the data is tied to that chat, you remove it by deleting the chat. In your case, deleting the conversation that pulled in those emails deletes the data Claude retrieved for it. The same method applies to calendar events or Drive documents retrieved in a chat.